Three tickets land in Devon's support queue at a company that hosts webinars in the browser. Each customer failed to join a session, and each pasted a different message. Devon wonders whether these belong to one known family of problems.

The Zoom plugin for Claude, a partner-built plugin in Anthropic's knowledge-work-plugins repository, has a Meeting SDK web reference called "Web: Joining Meeting Timeout / Browser Restriction". According to that reference, forum threads often report errors like these:

- "Joining meeting timeout"
- "Your network connection has timed out"
- "Your organization has disabled access to Zoom from the browser"

The reference handles all three on one page, with a shared set of questions, root causes and debug steps. Devon can compare each ticket's wording with these messages and, where it matches, work through that reference.